Two different "no" buttons exist in a knitting-pattern marketplace's connection flow, and its developer wonders whether each needs its own error value when reporting back to Claude.

They share one. The marketplace uses sign-up from a connector, part of the beta service for signing in with Claude. Claude sends an authorization request asking for access to the knitter's account, and your server sends its own sign-in request to `auth.claude.com` to learn who the knitter is. Your authorization server answers Claude with `error=access_denied` in two cases:

- The person declines on your permission screen, the page where they allow a client such as Claude.
- Your sign-in request returned `access_denied`, you showed your login page with a way to cancel, and the person canceled.

Both redirects use the `redirect_uri` and `state` from Claude's request. If that request was saved more than 30 minutes ago, don't redirect.